**Q: Which gems for the Ruby MCP client tutorial? And how do I scaffold it on Windows?**

Three gems: `anthropic`, `dotenv` and `mcp`. The Model Context Protocol (MCP) client tutorial for Ruby creates a project directory, generates a Gemfile with `bundle init`, adds those dependencies and makes an empty `client.rb`. In Windows PowerShell:

```powershell
mkdir mcp-client
cd mcp-client
bundle init
bundle add anthropic dotenv mcp
new-item client.rb
```

On macOS or Linux the first four commands are identical, and only the last one changes: use `touch client.rb` in place of `new-item client.rb`. The `client.rb` file is the project's main file, where the client code goes.